# Glossary built from one `ant` command

The terms below all come from a single debugging example for `ant`, the CLI for the Claude API:

```bash
ant --debug beta:agents list
```

Its trace opens like this:

```text
GET /v1/agents HTTP/1.1
Host: api.anthropic.com
Anthropic-Beta: managed-agents-2026-04-01
Anthropic-Version: 2026-10-21
Authorization: Bearer <REDACTED>
...
```

**Global flag.** An option that applies across endpoints. In this example `--debug` stands directly after `ant`, ahead of the resource and the action.

**Resource.** The thing being addressed, here `beta:agents`. Agents are in beta, along with sessions, deployments and environments.

**Action.** The operation performed on the resource, here `list`.

**Request line.** The first line of the trace, giving the HTTP method and path. Listing agents is a `GET` to `/v1/agents`.

**Host.** The server that receives the request, shown on the second line as `api.anthropic.com`.

**`beta:` namespace.** The command prefix for beta resources. It contributes nothing to the URL: the path `/v1/agents` has no beta segment. Its effect is visible on the third line, the `Anthropic-Beta` header.

**API version header.** The fourth line, `Anthropic-Version: 2026-10-21` in this example. The command contains no version argument, so the CLI supplied the header itself.

**Redaction.** Replacing a secret with a placeholder. The fifth line shows `<REDACTED>` where the API key would be.

**Ellipsis.** The `...` after the fifth line marks that the example is shortened. The five lines are the beginning of the trace, and the full output continues with the rest of the request and the response.